**Finding a Google Doc that a Cowork thread created**

*A thread in my project wrote something to a Google Doc rather than a local file. How do I find it again later without digging through the conversation?*

There are two places to look, in Cowork projects where the organization deploys Claude Desktop with its own model provider and has turned on the project coordinator. When a thread makes or changes a document that lives elsewhere, such as a Google Doc, you get a card with a link to it. The document is also listed under **Context** on the project's page. This covers edits to existing documents as well as newly made ones.